**Q: Here's my usual headache: config looks fine, permissions look fine, the thing still doesn't work, and I can't see into another team's system. How does the On-Call Kit want that logged?**

Two fields of an investigation entry in `lessons.md`, the incident log of Anthropic's On-Call Kit (anthropics/oncall-kit), handle this. "Checked out on paper" lists everything that should make the system work, each item verified ✅. The template calls this "the signature move before declaring a mystery." "Could not verify" states what wasn't verified, why, and the exact one-line command the owner should run: "hand the human a grep, not a mystery."

In the template's example of a deploy-status webhook going dark, config, endpoint and permissions checked out on paper. The identity arriving at the receiver could not be verified, so the entry leaves the owner a drafted one-line log query.